**Keeping the embedded Claude Code interface off some devices**

Suppose that only part of a fleet running Claude Desktop on third-party (3P) should have the embedded Claude Code interface. Leaving the configuration alone won't achieve that, because the feature starts out enabled. The administrator takes the configuration that the excluded devices receive and turns the feature off there. The feature being switched off is Code, and devices whose configuration doesn't turn it off keep the default, which is on.